Consider two prompt rewrites tried in sequence on a Claude app whose cost is being reduced against an eval. The first looks slightly better than the reigning prompt, but the gap is small enough to be run-to-run variation. The second comes out a little worse. Neither has beaten the incumbent, since a win must exceed the eval's noise, and the pair of consecutive failures closes prompt editing. The threshold that disqualified the first rewrite is the noise band.